**I remember picking our bucket for cases and transcripts during EFS setup, but I'd like to double-check it stuck before launch. Where do I look, and what if it's wrong?**

Go to the Workspaces page in the Claude Console at https://platform.claude.com/settings/workspaces and select the workspace that uses Enterprise Frontier Safeguards (EFS). Under **Data retention**, find **Cases, transcripts**. For an EFS workspace on Claude Models on Google Cloud (Anthropic managed), where the feature is in beta, that field should show your bucket.

Two results count as a failed check: the field isn't there at all, or it shows any value other than your bucket. In either case, delay the launch, keep real traffic off the workspace, and contact your Anthropic account team first.